At a craft brewery, an agent reads fermentation tank temperatures through a function that calls a sensor service on the plant network. That works. A second function, written to fetch hop prices from a supplier's website, cannot connect, although the same code ran fine on the developer's laptop.

Both functions are custom tools in Claude Managed Agents (beta), meaning tools run by the brewery's own code, and the worker of a self-hosted sandbox serves them. The worker runs inside the sandbox, so each tool reaches exactly what was configured for that sandbox: its internal services, its credentials and its network egress (outbound access), and nothing more.

The place to look is therefore the sandbox's configuration. The sensor service is within the sandbox's reach. For the price lookup to succeed, the egress configured for the sandbox has to include the supplier's site.